A remote URL alone doesn't make the `mcp_servers` parameter of the Claude Messages API the right choice. Consider a Model Context Protocol (MCP) server that publishes a code-review prompt and several documents as resources, and an app that wants to send both to Claude. The beta `mcp_servers` parameter is for cases that need only tools, so this app should open its own MCP connection instead. The same holds for an app that wants tighter control over that connection with the base SDK. Both should use the Anthropic SDK's client-side MCP helpers.